**Breaking down Claude usage by occupation and work task**

For public data on Claude usage by occupation or by work task, measured from Claude conversations, two tools apply:

```
econ_index_get_occupation_usage
econ_index_list_top_work_tasks
```

The first concerns occupations and the second concerns work tasks. Both come with the Anthropic Economic Index plugin, the read-only plugin listed in the Claude marketplace on claude.com.